Picking Claude Fable 5.1 or Claude Sonnet 5.6 decides which of the two shortest platform lists has your model with preserved thinking, the rules for using reasoning sent back from previous turns. In the Messages API, Claude Sonnet 5.6 appears on Microsoft Foundry (hosted on Azure) but not on Amazon Bedrock (the offering other than bedrock-runtime), and Claude Fable 5.1 is the reverse. Claude Haiku 5.5, Claude Sonnet 5.5, and Claude Opus 5.5 appear on both.